**A control's `rating`**

`rating` is the overall result of a control in the Claude Compliance API's security posture response, and it follows from the control's `status`. `passed` includes a control, automatic or manual, with an accepted risk in effect. `failed` means the control failed. `not_attested` marks a manual control (one only a person can check) with no attestation in effect. `descriptive` means not rated, which covers controls that do not apply or could not be read. An unknown rating should be read as not passed. Because of an attestation that the endpoint does not return, a control can be `failed` while the Security posture page shows Passed.